A team running a freight-tracking backend in Go wants Claude to summarize shipment notes. So far, one engineer has been assembling HTTP requests by hand, and the build server still uses an older Go toolchain.

The Anthropic Go SDK replaces that hand-written layer. It is Anthropic's library for reaching the Claude API from Go programs, and it follows two Go conventions. Cancellation works through `context`, which is passed into each call. Configuration uses functional options, meaning small functions handed to a constructor:

```go
client := anthropic.NewClient(
	option.WithAPIKey("my-anthropic-api-key"),
)
```

Before adopting it, the team has to check the toolchain. The library needs Go 1.25 or newer, so a build server on an earlier release must be upgraded first.